**Keeping exercise responses after an AI Fluency session**

Teachers who want to hold on to their answers from an AI Fluency for pK-12 Train the Trainer session have two options: downloading the responses or printing them. Those responses come from exercises completed during the session, in the same place where participants follow along and review key points. That place is the learner workbook from the Claude Academy kit.